A client or proxy that counts only text as activity can time out during long thinking on a streamed Claude API request. Raising its timeout solves this, and so does resetting its timer on each event, whether or not the event has text. The reset works because the API keeps the stream alive during reasoning by sending textless events, for example `thinking_delta` events whose `thinking` string is empty.